A graduate student, Yusuf, has a research codebase and a free hour before a meeting. He wants to try an AI agent on it but assumes setup will eat the whole hour.

According to Anthropic's article on the benefits of agentic coding, installing Claude Code takes just minutes, and it works in a terminal or IDE. Once it is installed, Yusuf navigates to his project directory and starts a session by running:

```
claude
```

The article describes what follows: Claude Code analyzes the project structure, identifies the framework and language patterns, and prepares to work with that specific development environment. This is why the command is run from the project directory, since that is the project Claude Code examines when the session begins.